# Sorting Exercise: Five Links and Claude's Web Fetch Tool

A research assistant on the Claude Messages API uses `claude-sonnet-5-6` with the web fetch tool, a server tool through which the API retrieves content at a URL. Claude decides when to fetch, based on the prompt and the URLs available, and then answers from the content with optional citations. Decide what happens to each link below.

**1. A static article that the user pasted.** It can be fetched. The URL appeared in a user message, and the API retrieves the page's full text content.

**2. A PDF report found in an earlier web search result.** It can be fetched, since previous web search and web fetch results count as sources of URLs. The PDF comes back as base64-encoded data and is processed like a PDF attached directly.

**3. An address that Claude wrote itself and nobody else mentioned.** It is refused. A URL appearing only in Claude's output is not fetchable.

**4. A link returned by one of the application's own tools.** Client-side tool results count as a source, unless the `url_sources` parameter is used to exclude them. The `allowed_domains` parameter can also rule the link out by restricting fetches to known safe domains. If the link appears to contain an API key or password, it is blocked unless that credential is in the system prompt or the text of a user message. These protections leave some residual exfiltration risk.

**5. A dashboard rendered with JavaScript behind a form.** Web fetch currently does not support JavaScript-rendered sites. Consider the browser use tool, a client tool in which the application drives the browser and returns page text or screenshots as tool results.